In one pull request, a developer for a wedding-planning chatbot both switched off the safeguard on a Claude resource and made the edit that forces Terraform to replace it. He hoped a single apply would cover both.

The Anthropic Terraform provider asks for these steps to be separated. The safeguard is deletion protection, controlled by the `deletion_protection` argument, and turning it off needs an apply of its own before a protected resource is destroyed or replaced. His pull request becomes a sequence:

1. Set `deletion_protection = false` on the resource and apply with no other change.
2. Make the edit that replaces the resource, and apply.
3. Set `deletion_protection = true` again, and apply.

Had he wanted to remove the resource for good, he would destroy it at step 2. The third step belongs to replacements, where a new resource exists to protect.